**Healthy** and **Failing**, in the **Delivery** column of the Claude Console, report on the last delivery of Claude API spans to an OpenTelemetry destination (an OTLP endpoint). **Healthy** means it succeeded. **Failing** means it did not, and hovering over the word displays the error. One exception matters after a repair: a destination that has just been enabled again may go on showing **Failing** and the old error until its next delivery.